Three MCP server connectors cover the live Zoom workflows that Claude can reach through one partner-built plugin. Meeting and recording work goes through `zoom-mcp`, Zoom Docs work goes through `zoom-docs-mcp`, and Whiteboard work goes through `zoom-whiteboard-mcp`. All three ship with the Zoom Plugin, which is kept in Anthropic's knowledge-work-plugins repository on GitHub.